Whether refreshing a 5-minute cached prefix beats buying the 1-hour duration depends partly on what each refresh costs, and that varies by Claude model. By list prices, a keep-alive request on Claude Haiku 5.5 costs double what it does on Claude Sonnet 5.5 or Claude Opus 5.5 relative to the input price, which is why Haiku 5.5 stays on the any-model rules for cache duration. The number behind this is the cache read multiplier: 0.1x on Haiku 5.5, 0.05x on those two models, and 0.025x on Claude Fable 5.2 and Claude Fable 5.1.